In its calculation step, the validate-data skill from Anthropic's Data Analyst plugin tells Claude to spot-check wherever that is possible. Claude recalculates a few key numbers independently, verifies that subtotals sum to totals, and checks that percentages sum to 100% (or close to it) where expected. It also confirms that YoY/MoM (year-over-year and month-over-month) comparisons use the correct base periods and that filters are applied consistently across all metrics.